**Which Claude models could control a desktop or browser in August 2026?**

Five models were named when desktop and browser control shipped as toolsets: Claude Opus 4.8, Claude Sonnet 5, Claude Opus 5, Claude Mythos 5, and Claude Fable 5. Claude API users got access on August 19, 2026. Google Cloud followed the next day, August 20, for those five models, with no difference in the `tools` entries. The toolsets are computer use, `computer_toolset_20260801`, and browser use, `browser_toolset_20260801`.